**Q: I rent out a flat in Spain and I'm new to all this. What would a conversation with the ARAG Spain connector in Claude actually look like?**

You start by asking in your own words about whatever concerns you as a landlord: unpaid rent, legal disputes, damage caused by a tenant, or other issues related to renting out a home. The ARAG Spain connector, which supports ARAG Home Rental at launch, can explain the protection available and ask you the minimum questions needed to check initial suitability. It lets you review your answers, and it can request an indicative annual price based on the rental and property details you provided. That price is indicative, and the suitability check is an initial one: the connector does not confirm insurance acceptance.